An analyst wants Claude to read an annual report alongside a competitor spreadsheet, with each file clearly labeled. Every file gets a numbered element like this one, where a filename identifies the file and further metadata subtags may be added:

```xml
<document index="2">
  <source>competitor_analysis_q2.xlsx</source>
  <document_content>
    {{COMPETITOR_ANALYSIS}}
  </document_content>
</document>
```

The numbered elements all sit inside one wrapper, and below its closing tag comes the request: "Analyze the annual report and competitor analysis. Identify strategic advantages and recommend Q3 focus areas." For current Claude models, such as Claude Haiku 4.5 and Claude 4.6 and later, that wrapper is the `<documents>` tag.